**Get Project Tags and Update Project Tags (Claude beta API)**

Get Project Tags retrieves the tags on one project, identified by `{claude_project_id}`. Update Project Tags sets or removes tags on that project. In the Claude beta API the two share a path:

```
GET  /v1/organizations/apps/projects/{claude_project_id}/tags
POST /v1/organizations/apps/projects/{claude_project_id}/tags
```

An update is a merge into the tags the project already has. Values for any keys the request doesn't name are kept.